The Claude Compliance API response `Local sessions are not available.` has status 404 but says nothing about any particular session. Local sessions are those that run on users' machines, and every call for them, the list included, returns this message while the endpoints are unavailable to your parent organization. The session ID makes no difference, and the condition can be temporary, so keep the IDs you have queued.